42Crunch API Security Testing is a plugin listed in the Claude marketplace. It installs in Claude Code and automates API security work directly there. Its stated aim concerns timing: the plugin is meant to catch API security issues during development. The marketplace listing summarizes it with the line "Catch API security issues during development: audit, scan, remediate, validate with AI guardrails in Claude Code."